Nadia manages a small product team at a logistics company. Her developers use coding agents every day, but the agents start each task knowing nothing about what the team has planned, which work depends on which, or how a feature was meant to be built. She wants something she can add to Claude that hands agents this background.

Pathmode is a plugin listed in the Claude marketplace for this purpose. Its listing describes it as a way to connect AI agents to a product team's Intent Layer, Pathmode's name for the place that holds the team's intents, and says agents get three things from it: strategic context, dependency graphs and implementation prompts. Nadia finds it at claude.com/marketplace/plugins/pathmode, where the listing has an "Add to Claude" link.